Claude Security, the beta vulnerability scanner in Claude.ai for Claude Enterprise accounts, supports GitHub Enterprise Server (GHES) and other Git providers, each with its own requirements. For GHES, the Claude GitHub App has to be installed on the organization's GHES instance, and that instance must already be connected to Claude Code in the cloud. For other Git providers, such as GitLab or BitBucket, what is needed is the repository's address and an auth token.